When a user wants Claude to look at or change the pages, databases, comments, files or assigned tasks in an ActVox workspace, the ActVox plugin supplies a skill for the job. Inspection comes first, and writing happens only at the user's request. The work goes through the actvox MCP (Model Context Protocol) server, and the skill itself is also named actvox.